**Long link prompts and fewer plugin questions in the Claude Code VS Code extension**

Installing a plugin through the Claude Code VS Code extension prompts the user just for required options lacking a default value, a change made on December 4, 2026 in version 2.1.337. The same version restored the ability to pass a prompt longer than 5,000 characters through a link. The links in question use the address `vscode://anthropic.claude-code/open`.